An events company tidies its Claude Enterprise workspace after each conference. A developer's cleanup script deletes the planning chats, but organizers report that some Claude Docs documents from those chats are still around.

That result is expected with the Compliance API. The script runs on an Enterprise Admin API key holding `delete:compliance_user_data`, a scope (named permission) that deletes chats, files, projects, project documents and code artifacts. Claude Docs documents are an example of code artifacts. Deleting a chat deletes its other artifacts, but it leaves its code artifacts in place.

The script should therefore delete the leftover code artifacts in a separate step, which the same scope permits. To read the records before deleting them, the key also needs `read:compliance_user_data`, because the delete scope doesn't cover read endpoints. Both scopes work only while the Compliance API is on.